Consider an integration on Claude Opus 4.1 or Claude Opus 4.5 with five user-defined tools, two of which need fine-grained streaming. Its Messages API requests currently carry the `fine-grained-tool-streaming-2025-05-14` beta header. In the move to Claude Opus 5.6, that header is removed and each of the two tools receives its replacement, the setting `eager_input_streaming: true`.